# How to turn on dynamic workflows in Claude Managed Agents

Dynamic workflows let a Claude Managed Agents agent handle a job with many pieces by writing a program that dispatches many agents and merges their results. The server's background execution of that program is known as a workflow run. Anthropic released the feature in beta on October 9, 2026, on the Claude Platform for API accounts. These steps follow the setup as it stood at that release.

**1. Use the beta header.** Dynamic workflows are offered under this header:

```
managed-agents-2026-04-01
```

**2. Set the agent's `multiagent` field.** Assigning the following value turns the feature on:

```json
{"type": "multiagent_20261001", "workflows": {"type": "enabled"}}
```

The value has two `type` keys. The outer one is `multiagent_20261001`, and the one nested inside `workflows` is `enabled`.

**3. Say in the system prompt when to start a run.** The `multiagent` field makes workflows available, while the guidance on when to use them goes in the agent's system prompt. Write there when the agent should start a workflow run.

**4. Follow the run on the event stream.** Every run reports through `workflow_run.*` events, which appear on the session's event stream. Look for event names that begin with `workflow_run.` to see what a run has reported.

Two dated identifiers are involved, and they are easy to confuse. The header is `managed-agents-2026-04-01`, and the outer type in the `multiagent` field is `multiagent_20261001`.